**Where does the OAuth app's client secret go? Managed Agents vault credential, Ruby SDK.**

It goes in `token_endpoint_auth`, a small hash nested inside the `refresh` hash, which is itself nested inside `auth`. For a Claude Managed Agents `mcp_oauth` credential, that hash has the form `{type: "client_secret_post", client_secret: "abc123..."}`. The `client_id` sits one level higher, directly in `refresh`, so the ID and the secret are not siblings. The value below is the `refresh:` entry of the `auth:` hash that you pass to `client.beta.vaults.credentials.create` when adding the credential to a vault.

```ruby
refresh = {
  token_endpoint: "https://slack.com/api/oauth.v2.access",
  client_id: "1234567890.0987654321",
  scope: "channels:read chat:write",
  refresh_token: "xoxe-1-...",
  token_endpoint_auth: {
    type: "client_secret_post",
    client_secret: "abc123..."
  }
}
```